Context window size affects which prompts a language model can handle. The context window is the text a model can reference while generating, and a larger one lets the model process and respond to prompts that are lengthier and more complex. A smaller one might restrict how well the model deals with long prompts, and might limit its ability to remain coherent as a conversation extends over many turns.